The flowchart Claude made for Ingrid, an implementation lead, is right almost everywhere. One box is the exception: her team's phase appears as a single step although it involves six. She worries that asking for more detail will bloat the entire chart.

Claude can expand one specific section of a flowchart while keeping the other sections at their current level of detail. In a follow-up message in the same conversation, Ingrid names the section, lists the steps to add, and asks Claude to leave the rest as it is:

```text
The implementation phase has a lot more steps than shown. Can you expand that section to include: technical discovery call, sandbox setup, data mapping session, initial configuration, testing phase, and training? Keep the other sections at their current level of detail.
```

The added depth goes only where her team needs it.